The Railway plugin for Claude Code is described in its marketplace listing as providing "a comprehensive skill for the full Railway lifecycle." By the listing's account, that lifecycle runs from creating projects and provisioning databases through deploying code and configuring environments to debugging production issues. The skill is meant to cover each of these stages on Railway directly from Claude Code.